Setting up a fitness-coaching backend on Azure Kubernetes Service (AKS) to call Claude, a developer finds two similar GUIDs on his Azure identity and cannot tell which goes where.

Entra Workload Identity on AKS requires a user-assigned managed identity, and each value has a separate job. The Client ID belongs in the Kubernetes service account annotation, and a webhook injects it into the pod as `AZURE_CLIENT_ID`. The Object (principal) ID shows up in the Entra token as the `oid` claim, which the Anthropic federation rule matches in Workload Identity Federation.

```bash
az identity create \
  --resource-group <RESOURCE_GROUP> \
  --name claude-inference-identity \
  --location <LOCATION>

IDENTITY_CLIENT_ID=$(az identity show \
  --resource-group <RESOURCE_GROUP> \
  --name claude-inference-identity \
  --query clientId -o tsv)

IDENTITY_OBJECT_ID=$(az identity show \
  --resource-group <RESOURCE_GROUP> \
  --name claude-inference-identity \
  --query principalId -o tsv)
```

He uses the `clientId` result in the annotation and the `principalId` result in the rule.